A prefix check is applied to Messages API requests on Claude Fable 5.2. The prefix of a `thinking` block is everything ahead of it in the conversation: the `system` prompt, the `tools`, and the earlier messages. A block is valid only against that prefix. If any of those parts has changed and the block is sent back, the check fails and, with `prefix_mismatch_behavior` at its default, the request gets a 400 error. Sending the identical body a second time produces the same failure.